**Honestly, a line in my close packet saying Stripe wasn't included seems like it only makes me look bad to my lender. Why does Anthropic's Small Business plugin put it in?**

The month-end-prep skill in Anthropic's Small Business plugin takes the opposite view: it says the "Not available" line protects the business owner. The close packet goes on to accountants and lenders, and the skill's position is that "A close packet that silently omits a processor is worse than one that says it did." Its example of the line reads:

```
Not available: Stripe — auth expired Jul 24. Stripe activity is not included
in this close.
```

With that line in place, a reader knows the payment processor's activity is missing from the close and knows the reason.